An OAuth library configured to send credentials through HTTP Basic will not authenticate against `auth.claude.com`, which ignores credentials in that `Authorization` header; its presence can even get a pushed authorization request (PAR) refused. Moving them to the URL query string fails too, because they are rejected there. In the Claude Platform OAuth beta, the right place is the request body of the PAR, token or revocation call, written as JSON or as `application/x-www-form-urlencoded` and labeled with the corresponding `Content-Type`.